Workloads that need zero data retention (ZDR) cannot have Claude Managed Agents rebuild an agent's memory store from earlier transcripts, unless they run as self-hosted Managed Agents under Legacy ZDR. That rebuilding job merges duplicate memory entries, replaces stale or contradicted ones with the latest value, and surfaces new insights. Its name is a dream, a research preview feature on the Claude API, and its ZDR status is "Not eligible" everywhere outside the Legacy ZDR self-hosted case.